**Our company's account goes through Anthropic's sales team. Does an admin have to enable the new Claude Console navigation for us?**

Nobody needs to enable anything. Anthropic's changelog says the new navigation is on for every Claude Console organization, and that covers sales-managed organizations like yours as well as self-serve ones. There is nothing to turn on, so seeing it only takes opening the Claude Console. Once there, you will find pages grouped into sidebar sections, such as Messages and Agents, along with a new top bar that holds search, docs and your credit balance.